A Claude tool conversation spans several turns, and a dropped connection or unparseable tool input may hit more than one of them. Only failures in a row should count toward giving up. With the streaming beta tool runner in the TypeScript SDK, write the retry loop as `for (let attempt = 0; ; attempt++)`, clear the counter whenever a turn completes, and stop retrying at `attempt >= 2`.

```typescript
// inside the loop over the runner
const message = await messageStream.finalMessage();
attempt = 0; // this turn completed

// inside the catch block
if (attempt >= 2) throw err;
```